Before moving a property-management assistant to Claude Sonnet 5.6, its lead engineer wants a checklist. The assistant triages tenant repair requests, and her plan so far is to switch models in staging and note whatever fails.

A list already exists. The Claude Sonnet 5.6 migration guide has a section titled "Request requirements", at https://platform.claude.com/docs/en/models/sonnet-5-6/migration-guide#request-requirements. It covers the settings that can make a request to `claude-sonnet-5-6` return a 400 error, such as forced tool use (making Claude call a tool), prefill (supplying the opening of Claude's reply), and sampling parameters (controls over how output is sampled). She can read it first and search her request code for each setting.

To have Claude review the project without changing anything, she can also use this prompt:

```text
/claude-api list what breaks moving to claude-sonnet-5-6. Don’t edit code.
```